A within-family Claude upgrade, such as one Opus version to the next, held or raised the number of solved tasks on every coding benchmark in Anthropic's upgrade and model-comparison measurements. Cost per solved task fell in most cases. Two upgrades on SWE-bench Pro problems were exceptions, costing more per solved task while solving more: Claude Opus 5 against Claude Opus 4.8, and Claude Fable 5.2 at `high` effort against Claude Fable 5.1. Research work behaved differently. On DeepResearch Bench II, Claude Fable 5.2 cost less per task than Claude Fable 5.1 at each effort level and scored lower.